To see only the files that belong to one Claude Managed Agents (beta) session, a developer passes that session's ID to the Files API list call. The ID should go in exactly as `sessions.create()` returned it, for example `sesn_011CZx...`, with nothing stripped, since its prefix is checked. The filter that receives it is named `scope_id`, written `?scope_id=<session_id>` in a raw HTTP request, and it works together with the `managed-agents-2026-04-01` beta header.